**Q: I'm new to binder design. If I feed the Binder Gauntlet screen proteins that shouldn't stick to PD-L1, does it actually reject them?**

In the back-tests in `binder-gauntlet/backtests.md` (Anthropic's life-sciences GitHub repository), it did. The screen runs three programs: ESMFold2 fast, ESMFold2 full with the target's alignment, and Protenix with the alignment. It averages their ipSAE interface-confidence scores into an "all three" value. All thirteen negatives, meaning eleven presumed non-binders and two negative anchors, stayed below 0.25 on that mean, and none reached 0.5 on any seed of any program. The highest were Top7 at 0.24, the anti-EGFR adnectin at 0.22, the anti-HER2 DARPin at 0.16 and brolucizumab at 0.15. These negatives were presumed not to bind PD-L1; they were not assayed.